A consultant looks after two plugins for a client, and neither one turns up when she browses the Claude directory. She needs to tell the client which absence is hers to fix.

The Claude directory developer portal at claude.ai/directory/manage shows a different status for each plugin bundle. The first reads **Not live yet**: the submission is marked published, but nothing is listed so far. Anthropic's directory team has to list it, so the next step is Anthropic's.

The second reads **Delisted**, meaning the plugin isn't visible in the directory. Here the next step is hers, and only if the client wants the plugin listed again. She selects **Relist plugin**, which asks for the listing back.